Response times are the only evidence a podcast show-notes generator has that its long formatting prompt is being reused. The Go developer times each Claude call with a stopwatch wrapper, sees noisy numbers, and cannot tell whether the change did anything.

The response reports this directly. With prompt caching on the Claude API, the Go SDK exposes two counters under `Usage`: `CacheCreationInputTokens` for input tokens written into the cache, and `CacheReadInputTokens` for input tokens read from it.

```go
resp, err := client.Messages.New(context.Background(), params)
if err != nil {
    log.Fatal(err)
}
fmt.Println("created:", resp.Usage.CacheCreationInputTokens)
fmt.Println("read:", resp.Usage.CacheReadInputTokens)
```

Here `params` is a `MessageNewParams` with `CacheControl` set. The developer can run two episodes back to back, within the default 5-minute lifetime, and compare both values across the calls. Hits show up in the read counter.